Restricted technical data halts a supplier RFQ (request for quote) at the earliest point: the block comes before the package is put together, rather than at the moment of sending. A mismatch between the drawing revision and the ERP item master is the other condition that stops work outright. Both rules are written up in `reference/hard-stops.md`, a reference file of the `supplier-quote-request` skill in Anthropic's Claude for Manufacturing plugin.